**`BetaMessageParam`**

`BetaMessageParam` is a type in the Anthropic Python SDK, imported from `anthropic.types.beta`, that annotates the messages given to the beta tool runner (`client.beta.messages.tool_runner`). The Claude Cookbook compaction tutorial dated November 24, 2025 declares its starting conversation as `list[BetaMessageParam]`. The list has one dictionary, whose `role` is `"user"` and whose `content` is the prompt text.

```python
from anthropic.types.beta import BetaMessageParam

messages: list[BetaMessageParam] = [
    {"role": "user", "content": "..."}
]
```